Didit's MCP (Model Context Protocol) server verifies businesses as well as individual people, according to the Didit listing in the Claude marketplace. For business verification the listing names registry lookups, beneficial owners and officer data. This capability belongs to the identity and fraud stack that Didit says its server opens to Claude over natural language.